# Choosing how to limit thinking on recent Claude models

On the Claude API, the `thinking` request parameter controls the reasoning a model does before it answers. A developer who wants little or no thinking has to pick a method by model, because the wrong value returns a 400 `invalid_request_error`.

**Claude Opus 4.8 or Claude Opus 4.7.** These two models accept `thinking: {type: "disabled"}`.

**Claude Fable 5, 5.1 or 5.2.** The `disabled` value is rejected with a 400. Leave the `thinking` parameter out of the request altogether.

**Claude Opus 5.6, Claude Sonnet 5.6 or Claude Opus 5.5.** Both `thinking: {type: "disabled"}` and `budget_tokens` fail here, with the message `"thinking.type.disabled" is not supported for this model`. Omit `thinking` and set the depth through `output_config.effort`, which is `medium` when unset.

```json
{
  "model": "claude-opus-5-6",
  "max_tokens": 1024,
  "output_config": {"effort": "medium"},
  "messages": [{"role": "user", "content": "Summarize this ticket."}]
}
```

**Claude Sonnet 5.5.** This model also refuses `disabled`, but it has its own off switch, and the 400 names it: `To turn thinking off on this model, send "thinking": {"type": "between_tools"} ...`. Three conditions come with `between_tools`: effort must be `high` or below, the request carries no other `thinking` field, and effort does not change per message. If those conditions do not fit, keep thinking on and choose a lower effort.

The `between_tools` value does not travel. Sent to any model other than Claude Sonnet 5.5, or sent to Claude Sonnet 5.5 at effort `xhigh` or `max`, it produces a 400, and the fix in those cases is to omit `thinking`.